**My understanding is that I don't need a separate validation pass before packaging, because the packaging script checks the skill itself. Is that correct, and what does it look at?**

That's correct. The `package_skill.py` script in the skill-creator skill (Anthropic's anthropics/financial-services repository) validates a skill automatically before it builds the .skill file. Four areas are checked:

- the format of the YAML frontmatter, the metadata block at the top of SKILL.md, and its required fields
- skill naming conventions and directory structure
- the completeness and quality of the description
- file organization and resource references

The purpose is to ensure the skill meets all requirements before it is distributed. Running `scripts/package_skill.py <path/to/skill-folder>` triggers these checks.